**How do I add Anthropic's Rust SDK to my project?**

Run this command in your Cargo project:

```sh
cargo add anthropic
```

That installs the Anthropic SDK for Rust, the library for calling the Claude API from Rust applications. The crate name is simply `anthropic`, and Anthropic has developed and maintained it since version 0.1.0. Before building, check that you have Rust 1.94.1 or later, a C compiler for the default TLS library, and a tokio runtime for the default HTTP client. Keep in mind that the SDK is a public beta, which means future versions may bring breaking changes.